For each new city, a walking-tour company generates an agent definition with `gen.py`. The developer has two requirements: the generated text must reach the API every time, and a crash in the generator must not lead to a half-configured agent.

With the Anthropic CLI, `ant`, one bash or zsh line meets both:

```sh
body=$(python3 gen.py) && ant beta:agents create <<<"$body"
```

Capturing the output first means that the body is complete before `ant` starts. A direct pipe can't promise this, since `ant` checks stdin once and waits at most 10 ms. The `&&` keeps `ant` from running when `gen.py` fails. The `<<<` operator is a here-string, which feeds the variable to stdin.

A here-string can put the body in a temp file. This form therefore isn't for a body whose required field holds a secret; `printf '%s' "$body" | ant ...` covers that case.